Swapping one Amazon S3 bucket for another in a single save or request doesn't, on its own, route new Sealed Safety Data to Anthropic-managed storage. For some time the data may simply keep landing in the bucket you replaced. Detaching that bucket first through the Claude Admin API is different and can send new data to Anthropic-managed storage. Since a bucket change, like a move off Enterprise Frontier Safeguards (beta), applies after a delay, retain the old customer-owned bucket along with Anthropic's access to it.